**A teammate's remote MCP server shows as `cached` in Claude Code, and mine never does. Why the difference?**

That status comes from the MCP discovery cache, which is off by default unless a gradual rollout has enabled it for your account. Your teammate may be in the rollout or may have switched it on. The `MCP_DISCOVERY_CACHE` environment variable controls it: `1` turns the cache on, and `0` keeps it off.

```bash
export MCP_DISCOVERY_CACHE=1
claude
```

With the cache on, a remote HTTP or SSE server that you've used before can show `cached`. Check your version too, because the `cached` status requires Claude Code v2.1.221 or later.